**Q: If a launch comes with a big marketing push, does the launch-review skill in claude-for-legal check the ad copy itself?**

It passes that part along. The launch-review skill belongs to the product-legal plugin in Anthropic's claude-for-legal GitHub repository, and it instructs Claude to hand off the claims section to a separate skill, marketing-claims-review, when a launch has a substantial marketing component. The condition matters: the handoff is tied to the marketing component being substantial. What gets handed over is the claims section. The plugin's README lists claims review before ship as the primary workflow for marketing teams, and every output of the plugin is a draft for attorney review, not a legal conclusion.